A graduate student has written a prompt that describes her lab's sample database and asks for a query, and she has been pasting it into a chat window by hand. She would rather send it from her Python notebook.

The Claude API with the `anthropic` Python SDK fits, and the Claude Cookbook guide "Text to SQL with Claude" (September 23, 2024) shows the call in its `generate_sql(prompt)` function. It uses `claude-sonnet-5-5`, sets `max_tokens` to 1000, and sends the whole prompt, with instructions, schema and question together, as a single user message.

```python
from anthropic import Anthropic

client = Anthropic()
MODEL_NAME = "claude-sonnet-5-5"

def generate_sql(prompt):
    response = client.messages.create(
        model=MODEL_NAME,
        max_tokens=1000,
        messages=[{"role": "user", "content": prompt}],
    )
    return "".join(block.text for block in response.content if block.type == "text").strip()
```

She sets the `ANTHROPIC_API_KEY` environment variable before creating the client. The last line keeps only text blocks, because current models may return a leading thinking block.